Which state comes next, and when should the work end? In the state Medicaid policy crawl of the fraud-detection skill, part of Anthropic's healthcare plugin, one check answers both questions. The first unchecked row, written `[ ]`, names the state to crawl; finding no unchecked row at all means the crawl is finished and the loop should stop. That check is made against the checklist file `STATES.md`, and it is step one of the per-tick steps in the skill's `CRAWL.md`.